**Q: Is there one request I can send to see whether my Claude apps gateway booted properly and accepted its config?**

Yes, fetch the gateway's OAuth discovery document, substituting your own public URL:

```bash
curl -s https://claude-gateway.internal.example.com/.well-known/oauth-authorization-server | jq
```

A response like the following means the Claude apps gateway is up, its config is valid, and every boot check passed:

```json
{
  "issuer": "https://claude-gateway.internal.example.com",
  "device_authorization_endpoint": "…/oauth/device_authorization",
  "token_endpoint": "…/oauth/token",
  "grant_types_supported": ["urn:ietf:params:oauth:grant-type:device_code", "refresh_token"]
}
```

Expect extra fields too, such as `response_types_supported` and `scopes_supported`. Should this request fail, boot didn't complete, so read the gateway's stderr output. This is the first of three pre-rollout checks, followed by a device authorization request and a browser sign-in. In Windows PowerShell, use `curl.exe` instead of `curl`.